# Who controls the environment for Claude Code cloud sessions

At a health-tech startup, engineering director Samuel wants every remote agent task to run with the same setup, one his team chose. In Claude Code cloud sessions, each task gets its own VM in an Anthropic-managed environment. The baseline approach is for organization Owners to create shared environments on the Cloud environments page in claude.ai admin settings. Members cannot change the settings of these shared environments, and Owners pick one as the organization's default.

That does not fully lock things down. On Anthropic-hosted environments, developers can still create personal environments with their own settings. If Samuel needs containment that nobody can step around, the locked option in Anthropic's enterprise guide to securing coding agents is to run Claude Code on infrastructure his organization operates itself.